**Data processor by Claude platform**

The data processor for a Claude deployment is either Anthropic or a cloud provider, and the platform decides which. Anthropic holds the role for the Claude API at `api.anthropic.com`, Claude in Microsoft Foundry, Claude Platform on AWS, and Claude Models on Google Cloud (Anthropic managed). The cloud provider holds it for Amazon Bedrock and for Claude Models on Google Cloud (Google managed). For those two platforms, the equivalent retention controls are described in the provider's own data retention and compliance documentation.